**How many misconceptions does the check-for-understanding skill use, and what if the Knowledge Graph only has one or two that fit?**

The k12-check-for-understanding skill (anthropics/k12-teacher-skills) has Claude prioritize the 3–5 errors from the Learning Commons Knowledge Graph that are most relevant to the confirmed learning component, the specific target chosen for the check, rather than to the standard as a whole. If fewer than three are relevant, Claude is told to fill the remaining slots from its own knowledge, but never to manufacture a documented error. For each error, the skill has Claude record whether it is a prerequisite gap or an on-grade confusion.